What should a sandbox be allowed to reach when the job is small? A developer at a board-game publisher lists the agent's needs: install a PDF library, post to Slack, and read one printer's price page. Opening the whole internet for that seems excessive.

Claude Managed Agents offers `limited` networking on the environment, the reusable sandbox config, and it opens only what the job requires. Three settings map to the three needs:

- `allow_package_managers: true` lets the agent install packages such as the PDF library.
- `allow_mcp_servers: true` gives access to declared MCP servers such as Slack. Listing every MCP server domain in `allowed_hosts` is the alternative. Without either, session creation fails with a 400.
- `allowed_hosts` names specific hosts, including the printer's site that an enabled `web_fetch` tool must reach.